Actions whose names contain `AccountExternalStorage` control storage destinations (connected buckets) for Enterprise Frontier Safeguards, a beta on Claude Platform on AWS. A custom IAM policy allows these six `aws-external-anthropic` actions on `Resource: "*"`:

- `RegisterAccountExternalStorage` connects a destination.
- `ActivateAccountExternalStorage` runs **Test setup**.
- `GetAccountExternalStorage` views one destination.
- `ListAccountExternalStorages` lists your destinations.
- `UpdateAccountExternalStorage` changes a display name.
- `DeregisterAccountExternalStorage` deletes a destination, without deleting the S3 bucket.